**If I edit a Bundle's instructions, do my channel's own instructions get overwritten?**

*Our #billing channel already has custom instructions in Claude Tag, and I don't want to lose them when I reword the Bundle that's attached there.*

They stay as they are. In the Claude Tag API (beta, Claude Enterprise organizations only), a Bundle is a named set of access, such as connectors and repositories, with optional instructions for Claude. Its instructions are separate from those of a Slack channel or workspace.

Watch the reach of your edit, though. The Bundle holds one text, and every channel or workspace where it's attached shares it. Rewording it for #billing rewords it everywhere else too. To instruct just one channel or workspace, change its Claude Tag settings instead.